Two dropdowns on a workspace's settings each ask for a bucket, and the developer of an aquarium's visitor Q&A kiosk takes that as a hint to provision two. The request to the cloud team is half written.

One bucket is the right plan. The workspace uses Enterprise Frontier Safeguards (EFS), in beta on Claude Platform, and the two settings are **Sealed Safety Data storage** and **Safety Case and Transcript storage**. The first holds Sealed Safety Data: prompts, responses and model reasoning encrypted in Anthropic's format, which your team can't read. The second receives Transcripts (readable copies of a prompt and response) and Safety Cases for your team's review.

When a workspace uses both, select the same bucket for each. Choosing a different bucket may save without complaint, but that success proves little: the other bucket might not receive Transcripts and Safety Cases.